Base44's app generation engine has been powered by Claude models since its launch in early 2025, according to Anthropic's customer story on Base44 dated July 15, 2026. Base44 is a vibe-coding platform on which people of any technical ability build full stack applications and websites, and the story covered the company's move to trusting Claude Fable 5 with its hardest engineering work.